A model-railway supplier's chatbot should answer from the company's own assembly manuals. So far the developer keeps a few vectorized paragraphs in a Python list, and he wants a worked guide to looking up passages for answers, with a proper store for the vectors.

This pattern is RAG (retrieval-augmented generation), and the vectors are embeddings, numerical representations of text that measure semantic similarity. The Claude Platform cookbook has a detailed RAG recipe on doing RAG with embeddings, and it includes vector databases. It is at https://platform.claude.com/cookbook/third-party-pinecone-rag-using-pinecone.

The embeddings themselves come from an outside vendor, because Anthropic does not offer its own embedding model. Voyage AI by MongoDB, with models such as `voyage-4`, is one provider, and several vendors are worth assessing for the specific use case.